**Q: Our whole app standardizes on `between_tools` for Claude Sonnet 5.5. One endpoint has no tools and applies eligibility rules to a form. Can it keep the same setting?**

Move that endpoint to adaptive thinking. The setting `thinking: {"type": "between_tools"}` runs Claude Sonnet 5.5 without up-front thinking, so in a request that has no tools the model simply answers without thinking first. Applying rules takes a few steps of working out, and accuracy on such tasks is lower under `between_tools`.

A prompt won't rescue it. Adding `Think the problem through before you answer.` to the system prompt has no effect in a tool-free `between_tools` request. Once the endpoint uses adaptive thinking, that same line at the end of the system prompt does make the model think first more often.